**Glossary: containers and resources in Claude Managed Agents**

**Environment.** A reusable configuration template, referenced by `environment_id` when a session is created. Its `config.type` determines whose infrastructure executes the agent's tools.

**Cloud environment.** An environment with `config.type` set to `"cloud"`. Tools run in containers in Anthropic's infrastructure, and a `networking` block sets the network policy.

**Self-hosted sandbox.** The result of `config: {type: "self_hosted"}`. Code, `bash` commands and file operations execute in a container under your control, while Anthropic continues to run the agent loop. The `networking` block has no application here, because egress is in your hands.

**Worker.** The outbound-polling component through which a self-hosted sandbox carries out tool execution.

**Resource.** Something attached to a session. There are three kinds: files, GitHub repositories and memory stores. A self-hosted environment handles all three differently from a cloud one, so mounting behavior learned on one type should not be assumed on the other.

**File resource.** A resource of type `file`, which refers to a file uploaded through the Files API by its `file_id`. The ceiling is 999 file resources per session.

**Repository resource.** A resource of type `github_repository`. One session may attach several GitHub repositories, so an agent that works on a service and its client library can have both.

**Memory store.** A resource of `type: "memory_store"`, which supplies persistent memory across sessions. Choose it when something the agent learns in one session has to be available in a later one. A session accepts at most 8 memory stores.